**Decision Guide: Does the Altimate Code Plugin Match Your Data Work?**

Three questions help a data team compare its needs with what the Altimate Code plugin's listing in the Claude marketplace describes.

**1. Where does your data live?**
According to the listing, the agent behind the plugin offers connectivity to these systems: DuckDB, MySQL, Postgres, Databricks, Redshift, BigQuery and Snowflake. A team that runs one of those seven will find its system named explicitly.

**2. What kind of task do you have?**
The listing says the agent has 100+ data tools that were purpose-built for this kind of work. If the task is examining queries, the matching item is SQL analysis. For tracing data at the level of individual columns, it is column-level lineage. Teams that use dbt will find dbt build/test/run among the listed capabilities. Warehouse profiling and FinOps (financial operations) are also named, alongside the database connectivity covered in the first question.

**3. Are you looking to hand the work to a specialized agent?**
Altimate Code works by delegation. The plugin passes dbt and warehouse work to altimate-code, a specialized agent with a command-line interface (CLI), and the data tools belong to that agent.

**Putting the answers together.** A team that builds and tests with dbt on Snowflake, for example, matches the listing on both its system and its task. So does a team that wants warehouse profiling on BigQuery. The listing itself is at claude.com/marketplace/plugins/altimate-code.